Customers of a camping-gear rental chat see "something went wrong" whenever staff halt the agent behind it. The developer would prefer a clear "temporarily unavailable" notice, but his handler treats every `400` alike.

A self-hosted Claude Managed Agents server marks this case specifically. While an agent is paused, three kinds of request fail with a `400` error whose `error.details.error_code` is `agent_paused`: new sessions, messages and tool confirmations. His handler can test that field and show the friendlier notice only when the value matches.

Tool results behave differently. The server still accepts them during the pause, so the component that returns availability lookups to the agent won't see the error for a plain result. The exception is a request that carries an interrupt along with the tool result, which isn't accepted.